Each response in a Claude Messages API tool loop includes the same top-level fields: `id`, `role`, `content`, `model`, `stop_reason` and `usage`. The `role` is `"assistant"`, and `usage` contains `input_tokens` and `output_tokens`. An `id` looks like `msg_014p7gG3wDgGV9EUtLvnow3U`. The response with the tool call shows all of them:

```json
{
  "id": "msg_014p7gG3wDgGV9EUtLvnow3U",
  "role": "assistant",
  "content": [
    { "type": "thinking", "thinking": "", "signature": "EosnCkYICxIMMb3L" },
    {
      "type": "tool_use",
      "id": "toolu_01T1x1fJ34qAmk2tNTrN7Up6",
      "name": "get_weather",
      "input": { "city": "San Francisco" }
    }
  ],
  "model": "claude-opus-5-6",
  "stop_reason": "tool_use",
  "usage": { "input_tokens": 610, "output_tokens": 74 }
}
```